A network engineer named Farid needs to confirm that the company's proxy variable is part of the Claude Code policy on every branch office laptop. He expects redacted telemetry to hide it entirely.

The name survives. With `OTEL_LOG_MANAGED_SETTINGS=1`, Claude Code v2.1.274 or later adds `managed_settings.settings`, a redacted JSON copy of the resolved managed settings, to the `claude_code.managed_settings_resolved` OpenTelemetry event. Entry names of maps, such as `env` variable names and plugin IDs, are exported as-is. Farid can search for `"HTTPS_PROXY":"[REDACTED]"` and see that the variable is present, though not its value.

Lists keep their length, and each entry is redacted by the same rules, so he can also count entries. Two cases differ. A setting whose entries the schema doesn't type, such as `vimInsertModeRemaps`, collapses into one `"[REDACTED]"`. `sandbox.ignoreViolations` appears as a list of its path lists, without the command patterns.